Mariam Patel built a skill for her team's reporting assistant, then replaced it with a better one. The old one is still there, and she wants to remove it with a single HTTP call from her deployment script.

The Claude API has an endpoint for this, Delete Skill, listed in the beta API reference. It is an HTTP `DELETE` request to `/v1/skills/{skill_id}`, where `{skill_id}` stands for the unique identifier of the skill she wants gone. Against `api.anthropic.com`, Mariam's script runs:

```bash
curl https://api.anthropic.com/v1/skills/$SKILL_ID \
    -X DELETE \
    -H 'anthropic-version: 2026-10-21' \
    -H "Authorization: Bearer $ANTHROPIC_API_KEY"
```

The method is `DELETE`, and the skill's ID goes in the URL path. She sets `SKILL_ID` to the old skill's identifier before the script runs.